An amateur soccer league pays for a match-recap writer all season. The developer assumes that renewing the league's Claude credential regularly keeps it alive indefinitely, and stores a single expiry date.

Linked billing on Claude Platform, which runs on the beta Claude Platform OAuth service, has two separate clocks. The access token, used to call Claude, lasts at most 1 hour. The refresh token, used to obtain new tokens, lasts at most 1 year counted from the code exchange that linked the customer, and refreshing never pushes that limit back. Each refresh response reports both lifetimes in seconds: `expires_in` for the access token and `refresh_token_expires_in` for the refresh token. The developer stores two expiry times, refreshes before the first passes, and links the league again before the second.